**Keeping what an agent writes**

If files produced by a Claude Code or Agent SDK agent have to persist fully, in-memory `tmpfs` storage won't serve, because its contents are gone once the container stops. An overlay filesystem is aimed at a different case, where changes are inspected before being applied or discarded. For output that is simply meant to last, mount a dedicated volume, and make sure it stays apart from any sensitive directories.